A colleague's notes mention an option for installing Claude Code plugins, and Dev is unsure whether the copy of Claude Code on his older workstation understands it. He has been guessing at flags and reading the errors.

His own installation can answer the question. From the shell, `claude plugin --help` shows which plugin subcommands his version of Claude Code has. Adding `--help` after a subcommand, in the form `claude plugin <subcommand> --help`, prints the full option list for that one subcommand.

```bash
claude plugin --help
claude plugin install --help
```

The second command lists every option that his version supports for `install`. That matters because some flags need a minimum version: `--marketplace`, for example, requires Claude Code v2.1.292 or later.